Some agents in Claude Managed Agents (beta) consult an advisor model for guidance and delegate to no one. When such an agent moves from `coordinator` to `multiagent_20261001`, one tempting way to prevent delegation is to turn off `subagents.inline_agents`, which lets the agent define subagents itself, and list no agents. That request fails with a 400 error. The approach that works is one level up: set `subagents` itself to `{"type": "disabled"}` in the `multiagent` block. None of this applies on Amazon Bedrock, which has neither the `multiagent_20261001` type nor advisor models.